Delete Bundle Credential, in Anthropic's beta organization API for Claude Tag, removes a credential together with the access to hosts that it gave:

```
DELETE /v1/organizations/claude_tag/bundles/{bundle_id}/credentials/{credential_id}
```

Claude Tag stops sending the credential within about a minute. A deletion cannot be undone. It also does not revoke the secret at the service.